Players in a chess coaching app sometimes reply within seconds and sometimes think for twenty minutes or come back the next morning. The developer lets the API remember each lesson so that requests stay small, and needs to know how long that memory can be counted on.

The feature is message threads, in beta on the Claude Messages API, where the API keeps the conversation and each later request sends only the new messages. Threads are best-effort and have two time limits:

- **5 minutes:** plan for a thread to expire this long after the last response that the API stored.
- **1 hour:** the API deletes every thread no more than this long after its last use.

A twenty-minute think is past the planning limit, and an overnight break is past deletion. The app therefore keeps the entire lesson itself, ready to send the full history in `messages`, which is the stateless default.